Is it a typo? A developer at a plant-nursery chatbot company has two role policies side by side for a customer's Amazon S3 bucket. One says "equals" throughout, and the other often says "not equals".

These are two separate styles in the Enterprise Frontier Safeguards (EFS) Terraform setup file on Claude Platform. Both test `aws:SourceIdentity`, the purpose named when a role is assumed. Every S3 statement of the transcripts role names one exact identity:

```hcl
StringEquals = { "aws:SourceIdentity" = "anthropic-efs-transcripts-check" }
```

The review role's write, read and `s3:ListBucket` statements exclude a single identity instead:

```hcl
StringNotEquals = { "aws:SourceIdentity" = "anthropic-efs-review-removal" }
```

A transcripts S3 statement therefore admits one identity, while those review statements shut out only `anthropic-efs-review-removal`. The copy being compared is for review only, and the customer runs only the file from the **Connect storage** dialog box.